The URL policy and the browser profile are the two safeguards to put in place before a driver for the beta browser toolset (Anthropic Python and TypeScript SDKs) touches anything other than a throwaway browser. The policy is a check that you write, and when it's absent the SDK checks no URL at all. The profile must be signed out of every account whose data or actions you wouldn't hand to Claude.